Replies to a `user.message` have no set timing when scripts are open in a Claude Managed Agents session with async tools (beta, header `managed-agents-2026-04-01`). The agent can read the message and respond before its scripts end, or it can read the message later. Its reply might not come until a script gives output. When the same response also starts a script or a wait, the reply might never reach the client as an `agent.message` event.